Against a thread that has gone idle with stop reason `end_turn` or `budget_reached`, the `user.interrupt` event of Claude Managed Agents (beta) does nothing. A thread is one agent's event stream within a session. One idle case behaves differently: when a session runs on a self-hosted environment and sits `idle` because its worker failed the work item it had claimed, `user.interrupt` re-queues that work so that it can be retried.